**Wording the confirmation message honestly**

A designer of a travel journal formatting service proposes this text for tour operators who disconnect: "All charges stop immediately." The developer has to check whether the promise holds.

It doesn't quite. Tour operators pay for their Claude requests through Linked billing, a feature of Claude Platform OAuth, which is in beta. After an unlink, new requests that bill the customer typically stop within about 10 seconds. That delay is the same whoever unlinked, the tour operator or the service's own team. Requests that are already running aren't cut off: they finish, and the customer is billed for them.

A more accurate message would read: "New charges usually stop within about 10 seconds. Work already in progress will complete and be billed to you."